A podcast network builds a container that drafts show notes with Anthropic's command-line tool. The build installs the tool using Go and asks for the latest release, yet every rebuild still yields a 1.x version. The log shows nothing wrong.

The cause is the module path of the `ant` CLI. Go requires the path of a module at major version 2 or later to end in that version, so the CLI's module path is now `github.com/anthropics/anthropic-cli/v2`. The old path keeps installing the latest v1 release, with no error or warning, which explains the clean log.

Adding `/v2` to the install command fixes the build:

```bash
# Before
go install 'github.com/anthropics/anthropic-cli/cmd/ant@latest'

# After
go install 'github.com/anthropics/anthropic-cli/v2/cmd/ant@latest'
```

This matters when migrating from Claude API version `2023-06-01`, because `ant` 2.0.0 is the first CLI version that uses `2026-10-21`.